Billed reviews can occur in Anthropic's Claude Ship even where Code Review is off, so leaving Code Review disabled does not rule out review charges. According to the November 23, 2026 beta announcement, these reviews can be started by the approval policy file that a team keeps in its repository, the policy applied by the Claude Approvals agent.